**Trust anchors in axt-verify: what the verifier will not take from the API**

A verifier that asks the server which key to trust, or which log it is reading, can be misled by that server. `axt-verify` avoids this dependency. It is Anthropic's open-source verifier for the Access Transparency transparency log, a beta feature of Claude Platform read through the Compliance API. It ships as one Go binary (github.com/anthropics/axt-verify) that runs on the customer's own infrastructure.

The log publishes checkpoints, which are signed statements that commit to every entry so far. The first line of a checkpoint is its origin, the string that identifies whose log it is. Two anchors decide whether a checkpoint is accepted.

*Signing keys.* Every release is built with one or more log signing keys from Anthropic's published key fingerprints, so the tool never queries the API about which key to believe. When Anthropic rotates a key, you move to the release carrying the new key on the switch date.

*The origin.* The tool computes the expected origin from the organization UUID given in `--org` and refuses any checkpoint whose origin line says something else. That UUID must come from the Claude Console, never from the Compliance API responses under verification.

The same rule covers organization hierarchies. A parent-organization key needs one copy of `axt-verify` per child organization, each with a separate `--org` and `--state` file. Each child's UUID appears at `platform.claude.com/settings/organization` after you switch to that child, or in the parent's list of organizations in the Console.

A team that needs its own implementation follows Anthropic's verification checklist with a tlog-tiles library that supports ECDSA note keys.